`Anthropic.APIError` sits at the root of the exception classes in the Claude TypeScript SDK: each of them extends it. It carries a typed `status` field, which a general-purpose handler can print next to the message. Because it matches the specific classes as well, any checks for those come before it.

```typescript
try {
  const response = await client.messages.create({
    model: "claude-opus-5-6",
    max_tokens: 16000,
    messages: [{ role: "user", content: "Hello" }],
  });
} catch (error) {
  if (error instanceof Anthropic.APIError) {
    console.error(`API error ${error.status}:`, error.message);
  }
}
```